# Code review: stale model settings in a Claude API service

A pull request reviewed in May 2026 contains this file, which uses the application's own setting names.

```yaml
triage_model: claude-3-haiku-20240307
writer_model: claude-3-7-sonnet-20250219
long_document_model: claude-sonnet-4-20250514
long_document_beta: context-1m-2025-08-07
long_document_input_limit: 1000000
```

**`triage_model`: blocking.** This ID is Claude Haiku 3. Its deprecation was announced on February 19, 2026 with a retirement date of April 20, 2026, and requests to it now return an error. Anthropic's recommended target is Claude Haiku 4.5.

**`writer_model`: blocking.** Claude Sonnet 3.7 has been retired since February 19, 2026, so every call fails. Upgrade to Claude Sonnet 4.6. Ongoing access to the old model is something researchers can request through the External Researcher Access Program.

**`long_document_model` and `long_document_beta`: blocking.** The pair assumes that Claude Sonnet 4 still accepts 1M tokens with the beta header. That beta ended on April 30, 2026 for Claude Sonnet 4 and Claude Sonnet 4.5. The header has no effect on them, and anything beyond the standard 200k-token context window produces an error. Claude Sonnet 4.6 and Claude Opus 4.6 support 1M tokens without a beta header, so change the model and drop the header line.

**`long_document_input_limit`: suggestion.** Read the value from the Models API instead of hard-coding it. Since March 18, 2026, these endpoints report what each model supports:

```
GET /v1/models
GET /v1/models/{model_id}
```

Both return `max_input_tokens`, `max_tokens` and a `capabilities` object. The service can fetch the entry for its configured model at startup and take its input limit from `max_input_tokens`.